After switching a real-estate listing writer from Claude Haiku 4.5 to Claude Haiku 5.5, a developer sees descriptions that stop mid-sentence, and his cost spreadsheet no longer matches usage. The prompts and property photos are unchanged.

His numbers were measured on the old model. Claude Haiku 5.5 uses a different tokenizer, so the same input text produces approximately 30 percent more tokens than on Claude Haiku 4.5, depending on content. A `max_tokens` limit tuned earlier might therefore cut off equivalent output. Large images count as more visual tokens: a 2,000 by 1,500 pixel photo costs about 2.5 times as many. In addition, Messages API requests that omit the `thinking` parameter run with adaptive thinking on Claude Haiku 5.5.

The fix is to recount each prompt with token counting and `model` set to `claude-haiku-5-5`, revisit `max_tokens`, and recompute the estimates with Claude Haiku 5.5's counts and prices.